# Handover memo: our Claude Tag provisioning script

You're taking over the script that configures Slack channels through the Claude Tag API. Here is what I'd want to know on day one.

**Access.** The API is a beta, available only to Claude Enterprise organizations. Its beta header is `experimental-claude-tag-2026-10-21`.

**What we call.** The script uses Set Up Slack Channel, Update Slack Channel and Update Slack Workspace. Both updates require a `settings` object (`Settings` in C# and Go), while setup accepts one and works without it. The change rules are identical across the three.

**Small requests.** The six settings are `enabled`, `instructions`, `model`, `environment_id`, `guest_policy` and `reply_mode`. None is mandatory, so we send only what a team asked for:

```json
{"settings": {"enabled": true, "model": "opus"}}
```

Our parser can still count on all six being present in each response.

**We aren't the only writer.** Organization owners edit the same settings at claude.ai/admin-settings/claude-tag (**Organization settings > Claude Tag**). When another change lands while our request is running, the API can answer with a `409` conflict error. That usually means none of our settings were stored, but read the channel before assuming so.

**One bad value sinks the batch.** If the API refuses `model` in the body above, `enabled` isn't stored either. When that happens in a setup call, the channel remains set up and needs an update with fixed values.

**Stale values look healthy.** The API checks `model` and `environment_id` at the moment they are written and not again. If an environment or model changes later, responses go on returning what was stored, so our nightly export records what was written and can't confirm that those values are still valid.